**How do I turn on a workload identity federation rule for one of my workspaces through the Claude API?**

Call the Add Federation Rule Workspace endpoint: `POST /v1/organizations/federation_rules/{federation_rule_id}/workspaces`. Its job is to enable an existing workload identity federation (WIF) rule for a workspace. You put the rule's ID in the URL path and name the workspace in the JSON body as `workspace_id`. The request has to carry an OAuth access token with the `org:admin` scope, because this endpoint does not accept Admin API keys. A successful call returns HTTP 200 with a `FederationRuleWorkspace` object, the record that links the rule to the workspace.